**Decision guide: labeling and releasing a change in anthropic-sdk-rust**

The `CLAUDE.md` of anthropics/anthropic-sdk-rust says that commit subjects and PR titles follow Conventional Commits, as in `feat(scope):`, `fix(scope):`, `chore` and `docs`. These questions settle the rest.

**Should the release be marked as breaking?** A `!` or a `BREAKING CHANGE:` footer does that, meaning a major version, or a minor one below 1.0. Only a maintainer adds one.

**Will users notice the change?** If so, it gets a changelog note, even when it fixes a bug, and it must not have a hidden commit type. Rejecting input that used to be accepted qualifies, and so does returning a different error type.

**Which type goes on a changelog entry?** An entry is a file that a PR adds to `.changelog/` when `.version-manifest.json` exists. Choose among `feat`, `fix`, `perf`, `revert`, `chore`, `docs`, `style`, `refactor` and `build`. CI fails a PR whose entry uses the hidden types `test` or `ci`, and a `!` doesn't change that.

**Does that manifest list several packages?** Then each has its own `CHANGELOG.md` and `.changelog/`, and the PR needs an entry in every package that it changes. A package whose `.changelog/` holds no file is left out of a release, so a change merged under the `skip-changelog` label waits until some other change adds an entry for that package.

**Who sets the version number?** Release automation writes it, so don't edit it by hand. Where PRs add entries, a maintainer adds `.changelog/version`, one line holding a version higher than the current one, and a PR containing only that file needs no entry. Without `.version-manifest.json`, the automation derives `CHANGELOG.md` and the version files from commit subjects, and a manual edit is overwritten or conflicts with the release PR.